**My recollection is that a Zoom Contact Center queue's interrupt settings and its interrupt menu are two separate endpoints. Can you confirm?**

Your recollection is correct. The Contact Center reference in the partner-built Zoom plugin for Claude shows two paths. Interrupt settings are updated with PATCH `/contact_center/queues/{queueId}/interrupt`, whose operation ID is `updateQueueInterrupts`.

The menu has its own path, `/contact_center/queues/{queueId}/interrupt_menu`, with two methods. POST assigns a menu-based interrupt to the queue (`assignQueueMenuBasedInterrupt`), and DELETE deletes the queue's interrupt menu configuration (`deleteQueueInterruptMenu`).

```
PATCH  /contact_center/queues/{queueId}/interrupt
POST   /contact_center/queues/{queueId}/interrupt_menu
DELETE /contact_center/queues/{queueId}/interrupt_menu
```